A general counsel at a publicly traded retailer is reading through what Anthropic's Corporate Counsel Plugin can do, and he cannot find any tools specific to governing a listed company. He wonders whether he has missed something.

He has not. The plugin, named `corporate-legal` in the claude-for-legal repository, counts public company governance among its four modules, or practice areas, and its setup command accepts `public` as a value for `--module`. Its README, however, lists no skills for the Public Company module and ends the skills table with this note: "Public Company skills coming in next release." The README assigns a general counsel at a public company three modules, M&A, Public Company, and Board & Secretary, and it does list skills for the other two, including closing-checklist and board-minutes.